**Q: In Anthropic's small-business plugin, a tool starting with `mcp__plugin_small-business_` refused my call. That means the connector isn't connected and Claude should ask me for exports, right?**

Not if your own entry for that connector is live. A connector can be registered twice: as the owner's own entry and as the plugin's manifest copy, named `small-business:<manifest key>`, whose tools carry that prefix. The plugin tells Claude to call whichever entry is authorized, and the owner's if both are. When the plugin copy refuses a call while the owner's entry is live, that does not count as "not connected", and it is no reason to take a skill's degradation path or to ask for exports. The rule lives in `connector-neutrality.md`, under "One connector, two registrations".